**`timeouts.upstream_ttfb_ms` on the Claude apps gateway**

`timeouts.upstream_ttfb_ms` is a Claude apps gateway setting that limits how long a response stream may take to start on an upstream, meaning a provider that the gateway sends requests to. Claude Code 2.1.295 (October 8, 2026) added support for it on the gateway's Bedrock, Vertex, Foundry and other cloud upstreams. When a value is set and a stream there has not started within it, the request fails over or gets a 502.